The `put-project-data-retention-storage` subcommand of `aws bedrock` attaches a bucket and key to one end customer's project during Enterprise Frontier Safeguards (EFS) onboarding on Amazon Bedrock. A platform runs it for each project and doesn't save the storage on its account.

```bash
aws bedrock put-project-data-retention-storage \
  --project-identifier "$PROJECT_ID" \
  --model-provider anthropic \
  --storage-destination customer_managed \
  --storage-configuration "kmsKeyArn=arn:aws:kms:us-east-1:111122223333:key/1234abcd-12ab-34cd-56ef-1234567890ab,s3BucketArn=arn:aws:s3:::amzn-s3-demo-bucket,s3BucketOwner=111122223333" \
  --region us-east-1
```

A `ConflictException` in reply means that AWS hasn't yet received Anthropic's approval. Waiting a few minutes and running the command again is the fix.